Two different timeouts can occur with the Claude API's code execution tool, and they are reported differently. If an entire tool call runs longer than the maximum execution time, the API answers with the error code `execution_time_exceeded`. If a single Python cell in programmatic tool calling (sandbox code invoking the request's other tools) goes over 90 seconds of wall-clock time, the result has its ordinary form. The signs to look for in that case are a non-zero `return_code` and the status message `detection_timeout` in the output.